**The `payroll` entry type**

`payroll` is the payroll accrual type in the `journal-entry` skill of Anthropic's finance plugin. It calculates accrued salaries for days worked but not yet paid, accrued benefits (health, retirement contributions and PTO, meaning paid time off), employer payroll tax accruals, and bonus accruals if applicable, based on plan terms. Debits go to salary expense, benefits expense and payroll tax expense. Credits go to accrued payroll, accrued benefits and accrued payroll taxes.